A developer whose Claude API requests give Claude a fixed number of thinking tokens is relying on a deprecated feature. That fixed budget, the `budget_tokens` field under thinking type `"enabled"`, belongs to extended thinking. Such requests migrate to adaptive thinking combined with effort. The fixed budget still has a place on earlier models that lack adaptive thinking, where extended thinking is the available thinking type.